**Q: I'm new to prompt evaluation. If my prompt asks Claude for Python snippets, JSON or regexes, what should I actually be scoring?**

Score three criteria, following the prompt evaluation in the Claude Academy course "Claude with Google Cloud's Vertex AI":

- **Format**: the response returns only the requested code type (Python, JSON or Regex), without explanations.
- **Valid Syntax**: the generated code actually parses correctly as the intended language.
- **Task Following**: the response directly addresses what was asked and is accurate.

Each criterion catches a different failure. A correct regex followed by a paragraph of commentary misses Format. A Python function with a syntax error misses Valid Syntax. Perfectly parseable JSON that answers a different question misses Task Following.